**Q: Translating a streaming Claude agent from Python to TypeScript, and the last line is `print(runner.until_done())`. Same method name over there, I take it?**

The TypeScript version ends another way: you await the runner object itself. In both SDKs the streaming tool runner (beta) is consumed by an outer loop over turns, and only the step after that loop changes form.

Python, with `stream=True`:

```python
for message_stream in runner:
    for event in message_stream:
        print("event:", event)

print(runner.until_done())
```

TypeScript, with `stream: true`:

```typescript
for await (const messageStream of runner) {
  for await (const event of messageStream) {
    console.log("event:", event);
  }
}

console.log(await runner);
```

So `runner.until_done()` in Python lines up with `await runner` in TypeScript. Don't confuse either with the per-turn calls on each `BetaMessageStream`, which are `get_final_message()` in Python and `finalMessage()` in TypeScript.